**I assumed the check against editing old turns was one account-wide switch. Why does it behave differently across our Claude models?**

Enforcement of the history-editing check is decided per model, so a single account can see different behavior:

- **Claude Fable 5.2 and Claude Mythos 5.2:** enforced for every account.
- **Claude Mythos 5.1:** enforced by default on the Claude API, Vertex and Foundry.
- **Claude Fable 5.1:** editing earlier turns invalidates thinking blocks, a behavior called "preserved thinking", but the edited history might or might not get a 400. On Bedrock and Vertex, that 400 applies to accounts and projects that first used Claude there on or after August 31, 2026.

An edited conversation that passes on Claude Fable 5.1 therefore tells you nothing about `claude-fable-5-2`, where no account is exempt.